**I set `max_content_tokens` so big documents would just get trimmed, yet a long PDF came back as `content_too_large`. Isn't that setting supposed to prevent this?**

It can't for a PDF. In the Claude API's web fetch tool, `max_content_tokens` truncates text content and doesn't apply to binary content such as PDFs.

The `content_too_large` error code has two triggers:

1. The fetched PDF would push the request past the PDF page or size limits. PDFs and images already in the conversation count toward those limits, so removing them can let the fetch succeed.
2. The content isn't text, HTML, or PDF (a ZIP file, for instance) and doesn't fit in the context window. The API estimates this against the remaining window, and the check doesn't apply to fetches from dynamic filtering, where Claude runs code to filter fetched content.

Your case is the first trigger.